**Joining text blocks from `response.content`**

`response.content` holds the content blocks of a Claude Messages API response, and each block has a `type`. The Claude Cookbook recipe "Using Haiku as a sub-agent," written with the Anthropic Python SDK, turns that content into a single string by keeping only blocks whose `type` is `"text"` and concatenating their `text` values with an empty separator. It returns the prompt written by Claude Opus 5.5 this way.

```python
response = client.messages.create(model="claude-opus-5-5", max_tokens=2048, messages=messages)
return "".join(block.text for block in response.content if block.type == "text")
```